A platform administrator routes all of her company's Claude Code traffic through an internal proxy. Several engineers report that their sessions keep ending with `Auto mode is unavailable — the server returned no safety verdict for the last 10 responses, so Claude stopped.` They send another message, work resumes, and the same stop returns soon after.

Auto mode needs a verdict from server-side classifier review before it approves an action. When this stop repeats and requests pass through an LLM gateway or proxy, the gateway is the thing to inspect. She should check two behaviors: whether it cuts streaming responses short, and whether it rewrites them. Claude Code's gateway compatibility guide lists what a gateway has to pass through unchanged.

While she investigates, engineers can switch out of auto mode and approve actions themselves.